Email best practices in the `content-creation` skill of Anthropic's marketing plugin start with subject lines that create urgency or curiosity or state clear value. The skill recommends personalizing by name, company or behavior where possible and using one visually distinct primary call to action (CTA) per email. Body copy should be scannable, with bold key phrases, short paragraphs and bullet points. It says to test everything, including subject lines, send times, CTA copy and layout, and it advises mobile-first design because, in its words, "most email is read on mobile".